**Q: My Claude Code plugin script has a separate grep pipeline for every setting, and it's getting repetitive. Can I read several fields in a single loop?**

A: Yes, the plugin-settings parsing reference in the plugin-dev toolkit parses all fields in one pass. A `while` loop reads `$FRONTMATTER`, the YAML between the `---` markers of `.claude/plugin-name.local.md`, and splits each line into `key` and `value` with `IFS=': '`. A `sed` command strips surrounding double quotes from the value, and a `case "$key"` statement assigns it to the matching variable.

```bash
while IFS=': ' read -r key value; do
  value=$(echo "$value" | sed 's/^"\(.*\)"$/\1/')

  case "$key" in
    enabled)
      ENABLED="$value"
      ;;
    mode)
      MODE="$value"
      ;;
    max_size)
      MAX_SIZE="$value"
      ;;
  esac
done <<< "$FRONTMATTER"
```